**Surely anything that makes a task finish sooner also makes it feel faster?**

Not always. Latency measures in a Claude API application can trade against each other. A candidate may shorten the whole task, counting every model call and tool run, while worsening the time to first visible output, which is when the first text or tool call appears after any thinking. If your users watch a response stream, that second wait matters to them too. Decide the worst value you will accept for it. Until you set one, the assumption is that it stays no worse than today, so a candidate that delays the first output falls outside the default even when total time improves.